The Supabase plugin for Claude Code links Claude directly to a user's Supabase backend. According to its marketplace listing, the connection supports database management, project operations, and development workflows. The plugin provides over 20 tools, and a user directs them through natural conversation to manage Supabase infrastructure.